**I'm new to this and trying to pick a name for a small side project. As I understand it, the MuuMuu Domain plugin can help me look for names and see prices in a chat, but I still pay on their website myself. Is that how it works?**

Yes, that matches how GMO Pepabo describes it. With the MuuMuu Domain plugin, which connects to the company's Muumuu Domain registration service, you can search for available domains, compare their pricing and start a purchase, all through conversation with an AI. The payment step is separate: you complete it yourself on the Muumuu Domain site. For your side project, you could ask about several candidate names, look at what each costs, pick one, and then go to the site to pay.